**I'm filling in config for Claude on Google Cloud and I've reached the location setting. Do I choose a region like I normally would, or is there a fixed value?**

Check first which offering you are configuring, because the two treat location differently. For Claude Models on Google Cloud (Anthropic managed), the location is `global`. For Claude Models on Google Cloud (Google managed), you call one of three kinds of endpoint: global, multi-region or regional. The Agent Platform hosts that the Google managed offering uses include `aiplatform.googleapis.com`, `aiplatform.us.rep.googleapis.com`, `aiplatform.eu.rep.googleapis.com` and the pattern `{region}-aiplatform.googleapis.com`. A regional endpoint therefore belongs to the Google managed side, and a configuration for the Anthropic managed offering uses `global`.